**Two of my self-hosted Managed Agents sessions share a memory store. One wrote a note and the other didn't see it right away. Isn't it a live shared mount?**

Not on a `self_hosted` environment. There, a Claude Managed Agents memory store (public beta) is a synced local copy. The SDK worker, `EnvironmentWorker`, downloads each attached store to `/mnt/memory/<store-name>/`, the same path cloud sessions use, and reconciles that copy with the store on an interval. Two consequences follow. A write becomes visible to other sessions only after sync, which explains the delay you saw. And when a local change conflicts with what the store holds, the conflict resolves in favor of the store. Plan for both if several self-hosted sessions write to the same files.